**Why a mod shouldn't await a submitted prompt mid-turn**

A prompt submitted by a Claude Code mod becomes a turn only once the session goes idle, and the promise for that submission resolves when the new turn begins. A handler that executes while Claude is still working would therefore be waiting on something that can't happen until the session is idle. The rule for mod authors is to leave off `await` in those handlers. The method with this behavior is `$.prompt.submit({ text })`, part of the mods API that hooks receive as `$`.